A cheaper token does not settle a cost comparison when the same text turns into about 30 percent more tokens. Both effects appear together in one migration to Claude Sonnet 5.6. That migration also brings thinking to every Messages API request, whether requested or not, and errors for any request that sets a thinking budget, sends `temperature`, `top_p`, or `top_k`, or forces tool use. The starting model in this case is Claude Sonnet 4.6, with the ID `claude-sonnet-4-6`.